**Troubleshooting: Linked billing requests are suddenly refused**

Linked billing is a beta feature of the Claude API, under Claude Platform OAuth, that lets your app bill requests to an organization linked to it. When billed requests that used to work begin to fail, the error points to the likely cause.

**`user_profile_billing_not_authorized`**

Find out whether someone was recently taken off the app's **Test users** list, the people allowed to link before the app is live. Removing a test user ends all connections to the app that this person approved. New requests billing those organizations typically stop within about 10 seconds and are refused with this error. If the app is live and a change to it is under review, one of the ended connections can belong to a customer's organization.

**`401 authentication_error`**

The same removal can produce this response instead. It can appear when a request uses the access token of a connection that has ended.

**`linked_billing_required`**

This error can have a different origin. Check whether Anthropic has limited your organization to billing customers, and whether the failing requests go through a link to the organization that owns the app. In that situation the link functions only in the **Testing** status, which means the app has not been published. After publication, requests billed through it get this error.

**While inspecting the request**

Confirm the beta header as well. Linked billing uses `user-profiles-billing-2026-10-01`, and the header is required only on requests that send `billing_policy`.